To display the screens being shared in a Zoom Video SDK session, a React app needs the IDs of whoever is sharing at that moment. It draws one `ScreenSharePlayerComponent` per ID and must place all of them within a `ScreenShareContainerComponent`, since that container is required. The list of IDs is the return value of `useScreenShareUsers()` in `@zoom/videosdk-react`.

```tsx
const screenshareusers = useScreenShareUsers();

<ScreenShareContainerComponent style={{ width: '100%', height: '400px' }}>
  {screenshareusers.map(userId => (
    <ScreenSharePlayerComponent key={userId} userId={userId} />
  ))}
</ScreenShareContainerComponent>
```